Dmitri builds Windows desktop tools by day and runs Claude Code, installed with `npm install -g`, inside WSL, the Linux environment on his Windows PC. He has already loaded nvm, the Node version switcher, in his Linux shell, but Windows paths still win. He is tempted to stop WSL from importing the Windows PATH or to remove Node.js from Windows altogether.

Both ideas cause damage. Setting `appendWindowsPath = false` breaks the ability to call Windows executables from WSL, and uninstalling Node.js from Windows should be avoided by anyone who uses it for Windows development, as Dmitri does. The fix for an npm-installed Claude Code is to put the Linux Node directory at the front of the PATH:

```bash
export PATH="$HOME/.nvm/versions/node/$(node -v)/bin:$PATH"
```

This step is for the case where nvm is loaded and Windows paths still take priority.